**Stopping developers from redirecting one Claude Code telemetry signal**

An administrator who wants to prevent developers from pointing Claude Code's metrics or logs at a different OpenTelemetry collector doesn't need to pin each signal separately. Per-signal endpoints such as `OTEL_EXPORTER_OTLP_METRICS_ENDPOINT` normally override the general endpoint, but on v2.1.217 or later Claude Code discards all developer-set ones at startup once managed settings, the administrator's configuration for all users, contain the generic `OTEL_EXPORTER_OTLP_ENDPOINT`. That one entry is enough to cover the per-signal endpoint variables. The rule isn't the relevant one for sessions that send their data to the collector chosen in the Enterprise Admin Console.